How do you know it is safe to send client traffic to self-hosted Claude Managed Agents again after a rollback? The evidence is one agent successfully running a command in a session that you start on the old release. Before that test, restart the workers and the port-forward that you stopped, if you had any. Clients stay stopped until the command runs. A failure here, like a failure at any earlier point in the rollback, means troubleshooting the deployment.